**Does correcting ground truth mean paying for fresh model outputs?**

*My understanding is that touching the answer key invalidates the baseline, so our Claude app has to generate every response again. Budget is tight.*

That understanding is mistaken. The app's responses did not change; only the standard they are graded against did. In the `/claude-api hillclimb` workflow, each eval run stores the full transcript for every case. Once you have corrected the faulty rubric or ground truth (the expected value), run the judge again over those stored transcripts, and the baseline is re-graded in place. The model under test is not called at all. Timing matters, though: complete the re-grade before round 1, the first round of changes, so that later rounds are compared against a correctly graded starting point.